# Troubleshooting project tags on the new version of Claude projects

Project tags (beta, Claude Enterprise plans) attach codes such as a charge code to a project so that its spend can be reported by that code. The new version of projects, also in beta, supports them with limits, and those limits explain the symptoms below.

**A teammate with edit access can't tag the project.**
The usual rule is that anyone with "Can edit" access can set a project's tags. On the new version of projects the rule is narrower: tagging is open only to the person who created the project. Ask the creator to set the value.

**The creator can't tag it either.**
Check whether the organization requires trusted devices. Organizations with that requirement can't yet tag projects on the new version.

**A script can't set the tags.**
The Admin API can set a project's tags, but it doesn't work yet for projects on the new version.

**Tags are missing after an upgrade.**
An upgrade to the new version carries the project's tags over. The exception is a project upgraded on or before November 30, 2026, whose tags may have to be added a second time. Spend counts toward a tag only once the tag takes effect, which takes about two hours, and earlier spend isn't reassigned, so restore missing tags before more work happens.

**The project's name isn't in the spend report.**
In Organization settings > Usage, the Spend by project section lists projects on the new version as "Private project" instead of by name.